An online bookshop's Rust backend receives Managed Agents webhooks, the HTTP deliveries that report events to an endpoint. Out of habit, the developer lets the web framework parse every request into a JSON value. To verify a delivery, he plans to serialize that value back into text and hand the result to the SDK.

That round trip supplies the wrong input. The Rust SDK's beta verification method has to be given the raw request body, as it arrived:

```rust
// body: the raw request body, not re-serialized JSON
let event = client.beta().webhooks().verify(&body, &headers)?;
```

He should change this route so that it reads the body unparsed and passes it along with the headers. Parsing first isn't needed anyway: `verify` checks the signature and timestamp and then returns the parsed event for the handler to use.